One Slack message tells you which connections a channel has for Claude Tag:

```text
@Claude what can you access from this channel?
```

Connections are the outside tools Claude can reach from that channel. Send the question before requesting a document review to confirm that the required Knowledge and docs connection, such as Google Drive, Notion, or Confluence, is in place. Should something be absent, an admin is the person who can add the missing connection.